**New to Claude Code here. A tutorial told me to type `/config`, but the menu won't come up in the VS Code chat panel. What am I missing?**

The `/config` command belongs to Claude Code's terminal interface. Neither the VS Code chat panel nor the desktop app opens it, so that tutorial step only works when you run Claude Code in a terminal.

From VS Code or the desktop app, you have two alternatives. You can use that app's own settings, or you can edit a settings file such as `~/.claude/settings.json` in an editor. Editing the file works because the terminal, the VS Code and JetBrains extensions, and the desktop app all read the same settings files on your machine.